**Self-test: four customers who need linking again**

Each case concerns Linked billing in Claude Platform OAuth (beta). A connection ties a customer's Claude organization to their user profile in your organization, and it has a refresh token if the customer approved `offline_access`. Decide what to do before reading the answer.

**Case 1.** A profile reads **Unlinked**, and the customer asks to resume. A colleague suggests a new profile for a clean start.
*Answer:* Send the customer to approve again with the profile they already have. The connection has ended, so no unlink is needed. A new profile would split the usage history.

**Case 2.** The connection is active, the customer never approved `offline_access`, and you need a new access token.
*Answer:* Leave the connection in place. Ask for approval again with the same `scope`, which gives you a new access token.

**Case 3.** The setup matches case 2, but the current access token was pasted into a public forum.
*Answer:* Unlink first, then request approval. A repeat approval doesn't revoke the leaked access token.

**Case 4.** The profile reads **Linked**, the connection has a refresh token, and that token was lost. An engineer wants to unlink right away and contact the customer tomorrow.
*Answer:* Arrange the time first, with someone who has the Admin or Billing role in the customer's organization. From the unlink until your new code exchange succeeds, billing through the connection is stopped. At the agreed time, unlink, then send the customer to approve with the existing user profile and the same scope, which includes `offline_access`. Store the new `connection_id` and OAuth tokens over the earlier ones, and the profile shows **Linked** again.